Asked to move an astronomy club's observation-log summarizer from an older Claude version to Claude Mythos 5.2, a volunteer programmer scans the list of upgrade instructions for an entry that begins with "Claude Mythos." None does, so he starts drafting his own steps from memory.

He can drop the draft. Migration to Claude Mythos 5.2 is documented on Claude Platform, in a guide it shares with another model. The full title is "Claude Fable 5.2 and Claude Mythos 5.2 migration guide," which puts Fable first and is easy to skim past when looking only for Mythos.

That single guide is the one to open whether the destination is Claude Mythos 5.2 or Claude Fable 5.2. The other three migration guides each cover a different single model: Claude Opus 5.6, Claude Sonnet 5.6 or Claude Haiku 5.5.